**"Connect" for Team and Enterprise members**

"Connect" is the button each member of a Team or Enterprise organization clicks to authenticate and start using a custom connector with Claude. A custom connector links Claude to a remote MCP (Model Context Protocol) server, and an Owner has to configure it for the organization first. The member then goes to the connectors page and finds it in the list, where it usually carries a "Custom" label.